**Q: Our dashboard tracks API exception rate and batch success counts, and both look perfect. Downstream, though, some records from Claude Sonnet 5.6 are blank. What is monitoring missing?**

Those metrics can't see a structured-output schema failure. On Claude Sonnet 5.6 and Claude Opus 5.6, output that never matches your JSON schema comes back from the Claude API as a billed 200 with `stop_reason: "schema_enforcement_failed"`. The Claude SDKs raise no API error for it and do not retry it, and the Batches API marks such a request `succeeded`.

Add a counter on `stop_reason` itself, for live calls and for each batch result. Discard flagged responses, since `content` can be empty or the JSON cut short. On Amazon Bedrock the failure does surface as a 400, or as an `error` event when streaming.